**Single-Region, enabled, co-located: the CMEK key on Claude Platform on AWS**

A CMEK key (customer-managed encryption key) for Claude Platform on AWS has to satisfy four conditions of state and location:

1. It is enabled.
2. It is single-Region.
3. It lives in the same AWS account as the workspace.
4. It lives in the same region as the workspace.

A key that misses any of the four causes the attach to fail, so compare the key against each line when that happens.